**Four anti-patterns in Ruby clients for Claude Managed Agents**

Each entry names a habit seen in code that uses the beta `client.beta.sessions.events` API of the Ruby SDK, followed by its replacement.

**The eager exit.** The loop breaks on every `session.status_idle` event. An idle session may be waiting on the client, in which case leaving abandons unfinished work. Read the stop reason, stay for `:requires_action`, and leave for anything else:

```ruby
in :"session.status_idle"
  break unless event.stop_reason.type == :requires_action
```

**The rubber stamp.** The reply to a paused tool call is hardcoded to `"allow"`. A pause asks for a decision, which belongs in an `approve` helper that the developer writes, either consulting a person or evaluating a rule. Unattended runs should deny.

```ruby
client.beta.sessions.events.send_(
  session.id,
  events: [{type: "user.tool_confirmation", tool_use_id: event.id,
            result: approve(event) ? "allow" : "deny"}]
)
```

**The double print.** After a reconnect, the client processes every streamed event without checking it against the listed history. Load `set`, fill a `Set` with the IDs from the history, and guard the top of the live loop:

```ruby
require "set"
seen_event_ids = Set.new
client.beta.sessions.events.list(session.id).auto_paging_each { |past| seen_event_ids << past.id }

stream.each do |event|
  next if seen_event_ids.include?(event.id)
  seen_event_ids << event.id
end
```

Here `stream` is the result of `stream_events(session.id)`, opened before the listing.

**The unconditional result.** The client runs its custom tool and posts output for every `agent.custom_tool_use` event. A call evaluated as `ask` needs confirmation before execution, and one evaluated as `deny` gets neither execution nor reply. For a permitted call, `send_` a `user.custom_tool_result` whose `custom_tool_use_id` is that event's own id (such as `"sevt_abc123"`) and whose `content` looks like `[{type: "text", text: "All 42 tests passed."}]`.